Six seconds after its last response, or ten seconds after the ClientHello that began its TLS handshake, a tunnel is closed if it has no request on it and nothing waiting to go to the client. The shorter figure is the five seconds of `Keep-Alive: timeout=5` with one more second added. These idle-tunnel deadlines are enforced by `srt-proxy`, the standalone proxy mode of Anthropic's Sandbox Runtime.